**Gateway or token endpoint: one role per address in Claude Tag**

An address registered in Claude Tag's **Federated agent access** serves one role within an organization: it is a gateway, or it is an authorization server's token endpoint. It can't be both. The reason is that a token sent to the gateway could be replayed to the authorization server as a grant. An admin whose gateway is connected at a given address has to enter the authorization server's own address as the token endpoint, or remove the gateway first.